**Launching the server in a Rivet Team Chat app**

Bringing the server up is the last step of the minimal Rivet bootstrap that the Zoom plugin provides in Anthropic's knowledge-work-plugins repository. By then the `TeamChatClient` has been built and its `chat_message.sent` handler is already in place. The example awaits one call, keeps what it returns as `server`, and prints `server.address()` under the label `"rivet server"`. That call is `teamchatClient.start()`.

```javascript
const server = await teamchatClient.start();
console.log("rivet server", server.address());
```